The Lightbringer plugin for Claude, which manages patents and inventions in the chat, supports collaboration on patent reviews. With it connected, users can list reviews, read the document along with its comment threads, and respond. They can also add comments or reply to comments, and these are anchored to specific passages.